Sorting out a telescope-rental company's agent, a C# developer has three piles of know-how: ordinary Word document handling, an in-house calibration procedure, and deployment notes committed next to the code. She needs to know where each pile goes.

Claude Managed Agents (beta) delivers such expertise as skills, which are reusable, file-based resources, and they arrive by two routes. The first is the agent's `skills` array, spelled `Skills` in C# and Go. It accepts two types: pre-built Anthropic skills for common document tasks (`docx` covers Word) and custom skills that she writes and uploads to her workspace, which suits the calibration procedure.

The second route is a GitHub repository mounted on the session, which fits the deployment notes. Repository skills are agent instructions, so she should mount only repositories she trusts. Self-hosted sandboxes don't support GitHub repository resources, and Amazon Bedrock uses folders instead of the Skills API or GitHub.